# Review of a Claude Enterprise rollout runbook

An admin drafted these steps for a Claude Enterprise organization that uses SCIM directory sync with its identity provider (IdP).

```
1. Push every IdP group to Claude.
2. Organization settings > Groups > "Check for updates" > Both.
3. Set the Design group's monthly limit on the Groups page.
4. Tell analysts to find analytics in organization settings.
```

**Line 1: narrow it.** Push only the groups you intend to use for role-based access control (RBAC) or spend limits. Syncing all IdP groups can slow page loads in the Groups section.

**Line 2: change the selection.** The path is right, and "Check for updates" is in the SCIM sync section. At the prompt to sync Groups, Members, or Both, pick Groups only, since syncing Members can affect provisioning and member access. The groups then appear as SCIM-sourced groups, which you assign to custom roles like manually created ones. Add a precondition too: with Invite only or JIT provisioning, SCIM-synced groups aren't supported for RBAC.

**Line 3: wrong page, missing condition.** Group spend limits are for usage-based billing organizations only, and they are set in Organization settings > Usage. Select the "By group/tier" tab under Spend limits, click "+," select the group, add a custom limit, and click "Add spend limit." State in the runbook that the amount is a per-user monthly limit.

**Line 4: wrong location.** Members who receive Analytics access through a custom role view analytics in Settings > Analytics, not in organization settings.